Among its budget optimization principles, the campaign-plan skill in Anthropic's marketing plugin says to start with the highest-confidence channel and allocate 60-70% of the paid budget there. A second principle is to reserve 15-20% for testing new channels or tactics. The skill is published in the anthropics/knowledge-work-plugins repository and is used to generate marketing campaign briefs.